**Q: What documents come out of a full rfq-to-quote run, and in what order?**

The rfq-to-quote skill in the Claude for Manufacturing plugin outputs, in order:

1. the intake form
2. the open questions, as sendable text
3. the provisional recommendation, with what would change it
4. the geometry estimate per line, or the reason there is none
5. the customer-facing quote
6. the internal cost-basis sheet
7. the assumptions and exclusions list

The internal sheet includes an hours-basis table. For each operation it gives the rung (the level of the hours ladder: routing, recorded actuals, geometry-derived or first principles), path, cutting-data basis, setup and run, range, variance and drivers.